Skill 9, the Meta-Framework of the scientific-problem-selection skill in the bio-research plugin (Anthropic's knowledge-work-plugins GitHub repository), guides a researcher through Skills 1-8 and calls for PubMed searches at six of them. Skill 1 (Ideation) searches assess generality, find precedents and gauge competition. Skill 2 (Risk) looks for technical feasibility, biological evidence and benchmarks. Skill 3 (Impact) gathers field exemplars, evaluation frameworks and benchmarks. Skill 4 (Parameters) collects successful parameter choices and cautionary tales. Skill 6 (Adversity) seeks productive pivots and upgrade examples. Skill 8 (Integration) draws on communication models and comprehensive references.